A training coordinator at a systems integrator is drafting next quarter's learning plan. His manager has asked for a complete list of the credentials staff can earn to prove their skill with Claude, with the exact names so the budget request is accurate.

The list has four entries. Members of the Claude Partner Network can earn these role-based Claude certifications:

- Claude Certified Associate: Foundations
- Claude Certified Developer: Foundations
- Claude Certified Architect: Foundations
- Claude Certified Architect: Professional

Three roles appear in the names: Associate, Developer and Architect. Each role has a Foundations certification, and Architect is the one role that also has a Professional certification. The coordinator should write the names in full, since two of them differ only in the last word, and note in the plan that the certifications are for Claude Partner Network members.